An admin setting up Claude at a nonprofit can choose Claude Academy material by need. Data handling and policy are the subject of a 25-minute tutorial, "Claude for Nonprofits: Data handling and your AI use policy", while the 15-minute use case "Generate an AI policy" deals with producing a policy. Two 20-minute tutorials address administration: "Claude Enterprise Administrator Guide" and "Claude Cowork Enterprise Admin Guide". The 15-minute tutorial "Scaling workflows with Claude at your organization" completes the set, which the Claude for nonprofits collection lists under "For admins: set up your organization".